Priyanka administers Claude Enterprise for a retail chain. Three designers want to work at claude.ai/design right away, and she has been keeping a spreadsheet of who is "allowed" in while asking everyone else to hold off.

The product at that address is standalone Claude Design, and it has real controls for this. To turn it on, Priyanka finds the "Enable for your organization" toggle under "Claude Design [standalone]" and switches it on. To replace the spreadsheet, she uses custom roles, which on Enterprise plans control access to standalone Claude Design. The Design capability, found under Artifacts, lets her phase access, starting with the three designers and widening it later.

Two cautions apply. This toggle doesn't turn on Claude Design in conversations and the Artifacts tab, which has a separate setting, and standalone Claude Design is going to close.